When a shopper starts a return, an online store's chat assistant receives several paragraphs of returns-handling instructions that apply for the rest of the chat. The developer wants to avoid processing those paragraphs uncached on every later turn.

The instructions arrive as a mid-conversation system message, a `role: "system"` entry appended to `messages` on the Claude Messages API with a supported model such as `claude-sonnet-5-6`. A message like this, with no `clear_at` set, is itself cacheable, since it joins the stable history once sent.

On the next turn, move the `cache_control` breakpoint to a block past the system message, or let the top-level automatic caching field do that. The instructions are then read from cache like any other turn. Turn-scoped messages (beta, `clear_at: "next_user_message"`) differ: they can't carry `cache_control`, and a cleared one is never part of a cache key.